A customer may send only a STEP file, without a drawing, when no CAD is available to open it. Three options follow in order. First, the STEP is read as plain text, each value cited and labelled unverified, under the heading "C1: STEP read without CAD (unverified)". Next comes a hand-entered feature list. Last, the design step, step 7, is skipped and labelled as such. This sequence is the no-CAD fallback for path C1 in the rfq-to-quote skill of the Claude for Manufacturing plugin.